# Worktree isolation for parallel agents in Claude Code

Agents that work at the same time in one directory all edit the same files. Claude Code offers worktree isolation for this situation. It is an isolation mode in which Claude runs in a separate git worktree, a second working directory of the repository, located under `.claude/worktrees/`.

Two kinds of separation result. The changes stay on a separate branch, and they stay in a separate directory. Each parallel agent therefore edits its own copy of the files.

The mode has two switches. The first is the `-w` flag:

```bash
claude -w
```

The second applies to subagents. A subagent is a specialized assistant that runs in its own context window, works on a delegated task and returns a summary to the main conversation. Adding this line to a subagent's config turns on worktree isolation for it:

```yaml
isolation: worktree
```

A context window of its own and a worktree of its own solve different problems. The context window keeps a large exploration out of the primary conversation. The worktree keeps file edits on their own branch and in their own directory.

The tool that starts subagents has changed its name. It was the `Task` tool and is now the Agent tool. Older settings and agent definitions that contain `Task(...)` still work, so a project that adds `isolation: worktree` to an existing subagent does not have to rewrite those entries first. A tutorial that describes Claude calling the `Task` tool to start a subagent is describing the Agent tool.